A `user.message` event delegates a task to a Claude Managed Agents (beta) session that has already been created. In Python it is sent like this:

```python
client.beta.sessions.events.send(
    session.id,
    events=[
        {
            "type": "user.message",
            "content": [
                {"type": "text", "text": "List the files in the working directory."}
            ],
        },
    ],
)
```

The first event can be supplied in the create request instead, through `initial_events`, which Java and PHP call `initialEvents` and C# and Go call `InitialEvents`. Most session samples require changes on Amazon Bedrock.